Marathon training plans span months, so a running-coach app has summarized one athlete's conversation twice. Its storage layer saves both summaries and sends them together, and the Claude API now answers with a 400.

The app uses on-demand compaction (beta `compact-2026-09-04`), and a request may hold at most one `compaction` block. More than one is rejected. The second compaction request should start with the first block, and once the new block arrives it is the only one sent.

Position is fixed as well. After adoption, meaning the first request that swaps the summarized messages for the block, the block stays at the front of `messages` on every later request:

```text
[newest compaction block] [kept turns] [new user turn]
```

A single "current block" slot that gets overwritten suits this rule better than a list that grows. Each request carrying the block also needs the beta header.